**Q: If an account isn't among the ones confirmed for the review, it gets listed as an exclusion in the `/pre-meeting` Data Note, correct?**

It does not. In Anthropic's Claude for Financial Advisors plugin, the `/pre-meeting` template states that an account outside the confirmed set is not an exclusion and is never named on the Data Note's "Figures computed on" line. That line gives the dollar total the figures were computed on and says what the total excludes. The exclusions it means are positions that were proxied or left out at the advisor's direction, and each one is named along with its value. When nothing was excluded, the line is omitted altogether.